After several rounds of edits to a tutoring company's agent, Gabriel wants to see which revisions of it exist so that he can look at an earlier one.

The Managed Agents API on Amazon Bedrock has a List Agent Versions endpoint for this. It is a GET request, with the agent's ID in place of `{agent_id}`:

```
GET /anthropic/v1/agents/{agent_id}/versions
```

The path adds `/versions` to the one used by Get Agent, `GET /anthropic/v1/agents/{agent_id}`. It is also distinct from List Agents, `GET /anthropic/v1/agents`, which takes no agent ID in its path.

Once Gabriel knows which version interests him, he can read fields such as `system`, `tools` and `metadata` by retrieving the agent by its `id`, adding `version` for a version that is not the current one.